**Q: Claude Code in VS Code showed me a message that `~/.claude/CLAUDE.md` no longer loads. I dismissed it and haven't seen it since. What was that about?**

That was a one-time notice, which explains why it hasn't come back. Claude Code 2.1.349 (December 16, 2026) added it to VS Code for one situation: the file `~/.claude/CLAUDE.md` no longer loads because the environment variable `CLAUDE_CONFIG_DIR` is set. Seeing the notice means the variable was set in your environment and the `CLAUDE.md` file under `~/.claude` was not being loaded as a result. Dismissing the message doesn't change that, so check whether `CLAUDE_CONFIG_DIR` is still set.